Knowledge content kept outside Zoom can be brought into Zoom Virtual Agent through web sync or through custom API connectors. The partner-built Zoom plugin for Claude covers the job with a combination of `virtual-agent`, `zoom-rest-api` and `zoom-oauth`. In the plugin's `zoom-general` skill, part of the anthropics/knowledge-work-plugins repository, the scenario is called the Virtual Agent Knowledge Base Sync Pipeline and links to `use-cases/virtual-agent-knowledge-base-sync-pipeline.md`.